**Streamlit's role in Anthropic's customer support walkthrough**

Streamlit, a Python framework, supplies the user interface for the small application that Anthropic's customer support agent guide assembles. The other two ingredients are the support prompt and the Anthropic SDK, which sends that prompt to Claude. The application exists for testing: the quality of a prompt is hard to know until it has been deployed in a test production setting and put through evaluations, and the Streamlit chat provides a place to deploy it.